**How much a Claude Desktop export can hold**

Up to 20 GB of files fit in an export from a third-party deployment of Claude Desktop, the same ceiling that an import has. Project files, attached files and output files were held to 100 MB limits before. One unreadable file or sub-folder also used to drop all of a project's files, and it no longer does. Both changes came in v6.6395.0 on 2026-11-17 and concern the export controlled by `claudeAiImport.exportEnabled`.